A marketing operations specialist tracks paid creator deals in one place, video views in another, link clicks in a third and sales outcomes in a data warehouse. He needs a structure that brings them into one report.

Zapier's influencer marketing dashboard, which Matt Brown built with Claude Cowork, shows one design. As Brown explained in Anthropic's Zapier Q&A, the architecture centers on a Zapier Table in which every influencer investment is a row. Automated sources progressively enrich each row: a web scraper pulls current view counts, the Bitly API captures click-through data, and Zapier's Databricks warehouse supplies downstream conversion and product-upgrade metrics. A Zap then transforms the table into a JSON feed, which the dashboard's front end consumes. The front end is hosted on GitHub Pages and maps the data against quarterly targets with daily updates.